A developer building a recipe-suggestion backend in Java logs the JSON that the Claude API returns and notices a field that the `Message` class has no accessor for. Her first idea is to repeat the call with a separate HTTP library and parse the body by hand.

The Anthropic Java SDK already keeps such fields. Undocumented response properties are available from the `_additionalProperties()` method on the response object, which returns a `Map<String, JsonValue>` keyed by property name. `JsonValue` is the SDK's class for an arbitrary JSON value. With `client` as her `AnthropicClient` and `params` as the `MessageCreateParams` she built, she looks up the field by name, shown here as `secretProperty`:

```java
import com.anthropic.core.JsonValue;
import java.util.Map;

Map<String, JsonValue> additionalProperties = client
    .messages()
    .create(params)
    ._additionalProperties();

JsonValue secretPropertyValue = additionalProperties.get("secretProperty");
```

The extra field comes from the same `create(...)` call that produces the message.